**Q: I started the AI governance plugin's setup from inside a project folder and got a warning about scope. What's going on?**

That is the install scope check in the cold-start-interview skill of the ai-governance-legal plugin, from Anthropic's claude-for-legal GitHub repository. Before the orientation, the skill tells Claude to notice whether the working directory is inside a project rather than your home directory. If it is, Claude is to warn once that the plugin may be project-scoped and can only read files in that directory, not elsewhere such as Downloads, Documents or Dropbox. The skill has Claude ask you to confirm a choice before proceeding: continue with project scope and move your files into the folder, or pause to reinstall user-scoped as described in QUICKSTART.md. When the working directory is your home directory, the check is skipped silently.